Account linking for a bike-rental chatbot works on a laptop but fails with `invalid_grant` once it runs on several servers. The random secret created when the flow starts sits in one server's memory, and a different server finishes the flow with the wrong value. A teammate proposes dropping that step altogether.

That isn't an option. Claude Platform OAuth (a beta service whose behavior can change) requires PKCE, defined in RFC 7636, with the `S256` method on every authorization request. A pushed authorization request sent to `auth.claude.com` without a PKCE challenge returns `invalid_request`.

The fix is to keep the `code_verifier` where any server can read it, and to send the matching value when exchanging the code at `https://auth.claude.com/v1/oauth/token`. A code that doesn't match the `code_verifier` returns `invalid_grant`, and the mismatch uses up the code, so retrying with that code won't help.